**Q: If I finish "AI Fluency for Creative Work" and decide not to use AI, did I miss the point?**

No. The Claude Academy course "AI Fluency for Creative Work" counts "no AI" and "AI integration" as equally legitimate outcomes. One creator can finish the course and keep AI out of their practice, another can finish it and bring AI in, and both results fit what the course teaches. The test it applies is how you reached the result: the outcome should come from analysis and should not be a default. Avoiding AI without examining the choice falls short of that standard, and so does adopting AI without examining it.